**The reply box that returns 403**

A gardening-advice app displays an agent's ongoing run perfectly, yet pressing Send on a follow-up question fails with HTTP 403. The backend's identity holds `roles/claude.viewer`, which explains why reading works and writing does not.

On Claude Models on Google Cloud (Anthropic managed), sending events to a session needs the Google Cloud IAM permission `sessions.update`, found only in `roles/claude.user` and `roles/claude.admin`. That permission authorizes five routes:

```
POST   /v1/sessions/{session_id}
POST   /v1/sessions/{session_id}/events
POST   /v1/sessions/{session_id}/resources
POST   /v1/sessions/{session_id}/resources/{resource_id}
DELETE /v1/sessions/{session_id}/resources/{resource_id}
```

In order, they update the session, send events, and add, change or remove session resources. The last route uses the DELETE method but still falls under `sessions.update`, and `sessions.delete` plays no part in it. Granting `roles/claude.user` on the Google Cloud project fixes the Send button.